Three sticky notes hang on the monitor of a developer who maintains an internal set-design catalog search for a film studio: "bucket?", "toggle?", "test?". He knows the pieces of Anthropic's safeguards rollout but not their order or where they live.

For Enterprise Frontier Safeguards (EFS), a beta feature, on Claude Platform on AWS, the work happens in the Claude Console, which he opens from the AWS Console. His notes match the three parts of setup:

1. Add the cloud resources, meaning the storage buckets and encryption keys.
2. Turn on EFS for a workspace.
3. Check the setup.

He should plan before part one, since some of the choices along the way can't be undone.